Dmitri, an analyst at a retail chain, asked Claude to describe a store performance deck with a one-line request. What he actually needs is text containing every figure from every chart, so that later questions can be answered without the slides.

The Claude Cookbook recipe "Working with charts, graphs, and slide decks" gets a complete narration by giving Claude a reason to be exhaustive. Its prompt, sent to `claude-sonnet-5-5` through the Claude API with the Anthropic Python SDK, has Claude act as the presenter and includes these two instructions:

```
Do not leave any details un-narrated as some of your viewers are vision-impaired, so if you don't narrate every number they won't know the number.
```

```
Use excruciating detail for each page, ensuring you describe every visual element and number present. Show the full response in a single message.
```

Dmitri adds both lines to the text block that follows his PDF `document` block. The first explains why a skipped number matters, and the second sets the level of detail expected on each page.